With Managed Agents, SDK tracing in the Anthropic SDK produces OpenTelemetry spans for the requests that your own code sends. The events that you send to a session are one example of such requests. This support is available with all models on the Claude API, Claude Platform on AWS, and Claude Models on Google Cloud (Anthropic managed).